**It's 09:00 UTC on Wednesday and my newest Claude Enterprise skill usage numbers are from Monday. Is something broken?**

Probably not. In the Claude Enterprise Analytics API, the engagement and adoption endpoints (user activity, summaries, projects, skills, and connectors) return a per-day snapshot for the date you specify. A day's data typically becomes available by about 13:00–13:30 UTC on the following day, which is a 1-day lag.

Tuesday's snapshot should therefore appear around 13:00–13:30 UTC on Wednesday. Before then, the most recent available day is usually 2 days before the current UTC date, which is Monday in your case. The window is typical rather than guaranteed: data lands later on days when an upstream data pipeline runs late.